**`budget_reached` stop reason (Claude Managed Agents, beta)**

`budget_reached` is a `stop_reason.type` on the `session.status_idle` event in the Claude API's Managed Agents beta. It has two causes: the session's tracked list cost reached its budget, or the session's usage includes a model with no list price, which the budget cannot measure. Raise the budget to continue. If raising it is rejected because a model has no list price, remove the budget.

```json
{
  "type": "session.status_idle",
  "stop_reason": { "type": "budget_reached" }
}
```